**Q: I never enabled any reasoning feature in my Claude API requests to `claude-opus-5-5`. So it's off until I opt in, I assume?**

That assumption doesn't hold for Claude Opus 5.5. The model uses adaptive thinking, a mode in which it decides for itself how much to think, and on this model the mode is always on. There is nothing to opt in to, and it can't be turned off.

What you can adjust is depth. The effort parameter steers how much thinking Claude Opus 5.5 does, and on the Claude API its default is `medium`. Since your requests leave effort unset, they run with adaptive thinking at `medium`. To change the thinking depth, set the effort parameter explicitly.